A TypeScript developer at a moving company has YAML that makes the quoting agent send its signed identity token to an MCP server, and she wants the same setup in code. For self-hosted Claude Managed Agents, the SDK doesn't have the `auth` or `agent_token_header` fields of an MCP server entry.

She can add the field to the entry as an extra field, or send the request as plain JSON containing this list:

```json
{
  "mcp_servers": [
    {
      "type": "url",
      "name": "tickets",
      "url": "https://mcp-gateway.example.com/tickets",
      "auth": {
        "type": "agent_token",
        "audience": "https://mcp-gateway.example.com"
      }
    }
  ]
}
```

Some SDK guides show extra fields only at a request's top level, and not within a list entry. In that case, `mcp_servers` itself becomes the extra field, and the whole list goes that way, with `auth` or `agent_token_header` inside its entry.